A Rust programmer has spent a year refining her Zed shortcuts, with comments explaining each one. She wants Shift+Enter to add a new line when she uses the Claude Code CLI in Zed's terminal, and she is copying the keymap aside by hand before letting any tool touch it.

Claude Code's `/terminal-setup` command handles that precaution. In Zed, it updates `keymap.json` in place. If the keymap already has bindings and none of them is a Terminal `shift-enter`, Claude Code first backs the file up to a copy in the same directory, with a name such as `keymap.json.1a2b3c4d.bak`. It then merges in the Shift+Enter binding and keeps her other keybindings and comments.

There are exceptions: if Claude Code can't read, parse, back up, or verify the file, it leaves it unchanged, and a symlinked keymap needs the binding added by hand.